`/plugin-dev:create-plugin`, the guided command in Anthropic's plugin-dev plugin, recommends a different test for each type of Claude Code plugin component. Skills are tested by asking questions that use the trigger phrases from their descriptions. User-invoked skills, which run as slash commands, are tested by running `/plugin-name:skill-name` with various arguments. Agents are tested by creating scenarios that match the agent examples.